An e-learning company's developer tests an admin script for Claude's Slack settings from inside a Claude sandbox. The requests are refused with `403`, and swapping keys makes no difference.

How to read a `403` from the Claude Tag API (a beta for Claude Enterprise organizations only) depends on whether `error.details.error_code` is present. When it is, the cause is the kind of key, the key's scopes, or a change the organization can't make. For instance, `api_key_scope_missing` means the key lacks the required scope: `read:claude_tag` for reads, `write:claude_tag` for changes.

A response without a code calls for other checks. One possible cause matches this developer's setup, namely a request sent from a Claude sandbox whose network access is restricted. The fix for that cause is to send the request from outside the sandbox.